**Does waiting cost runtime in Claude Managed Agents?**

Whether a wait adds runtime cost depends on what is being waited for. In a Claude Managed Agents session with async tools, a call pending on your answer adds none, provided all other work has finished and the session has gone idle. Waiting on a script or on a server-run call does add runtime. Scripts that the server paused, because the agent has a lot of unread output, can add it as well. The general rule is tied to session status: any time spent `running` accrues runtime.